**Troubleshooting: Get Plugin returns a 400 or a 404**

This entry covers Get Plugin (`GET /v1/organizations/plugins/{plugin_id}`) in the Claude API's Plugins API, mainly requests that use `organization_id`, the optional query parameter that names the organization to read.

**A 400 after adding `organization_id`.** Check the format of the value. It has to be either the organization's UUID or its `org_`-prefixed ID, and a value that is neither produces a 400.

**A 404 with a parent-wide key.** A parent-wide key here means a `read:org_audit` or `read:compliance_org_data` key created for all of a parent organization's linked organizations. A 404 comes back if the named organization is not a child of the key's parent. It also comes back if the Plugins API is not available in that organization. The API serves Claude Enterprise organizations only, so a Claude Platform (Claude Console) organization, or one with HIPAA readiness enabled, does not have it.

**A 404 with any other key.** Keys outside the parent-wide category may put only their own organization's ID in `organization_id`. Naming a different organization returns a 404.

**Two requirements to confirm on any failing request:**

- When the key has no organization of its own, `organization_id` must be sent on every call, even though the parameter is otherwise optional.
- When the request omits `anthropic-beta: ce-plugins-2026-09-01`, it must include `anthropic-version`. The beta header is accepted, but its absence alone is not a fault, because Get Plugin does not require it.